Docker Desktop, along with similar container runtimes, can intercept outbound traffic on your machine. For Claude Code, that interception can cause `Unable to connect to API` failures even when `curl -I https://api.anthropic.com` reaches the Claude API without trouble. To rule the runtime out as the cause, quit Docker Desktop or the comparable tool and try the request in Claude Code again.